Three to four minutes is the estimated duration of the intake and assessment stage of a prior authorization review, and what that stage produces is one consolidated file, `waypoints/assessment.json`. The workflow does not move to the decision stage by itself: it asks the user whether to proceed to Subskill 2, and it saves and exits if the answer is N. Both the time estimate and the pause come from Subskill 1 of the prior-auth-review-skill in Anthropic's anthropics/healthcare repository.